A developer tells Chloe, the tooling administrator, that he was blocked earlier than he expected. He belongs to several groups, and she suspects someone lowered a limit last week. She needs to learn which ceiling really applies to him and who changed what.

Two endpoints in the Claude apps gateway admin API answer those questions. `GET /v1/organizations/spend_limits/effective` returns the resolved cap and the to-date spend per principal per period, where a principal is a user identified by their OIDC `sub`. `GET /v1/organizations/spend_limits/audit` returns the trail of admin mutations, newest first, and accepts the query parameters `limit` and `after_id`:

```bash
curl -sS "https://claude-gateway.internal.example.com/v1/organizations/spend_limits/audit?limit=20" \
  -H "x-api-key: $GATEWAY_ADMIN_READ_KEY"
```

Both calls are `GET` requests, so a key from `admin.read_keys` is enough. The audit rows include before and after snapshots of each changed cap.